Fellow.ai has a listing in the Claude marketplace, at claude.com/marketplace/plugins/fellow-ai. The tagline on that page reads "Chat with your meetings to uncover actionable insights." An "Add to Claude" link on the same page, which opens in a new tab, is how a visitor adds Fellow.ai to Claude from the listing.